When a packaging run for a Claude skill ends with a list of errors and no .skill file, validation has failed. Validation checks items such as YAML frontmatter, naming conventions, description quality and resource references. The remedy is to correct each reported error and repeat the command:

```bash
scripts/package_skill.py <path/to/skill-folder>
```

Exiting on failure without a package is the behavior that the skill-creator skill describes for `package_skill.py` in Anthropic's GitHub repository anthropics/financial-services.